**Q: My understanding is that Netomi built Cortex as a middle path between hand-designing everything and letting the AI do whatever it likes. Fair reading?**

Yes, that matches how Puneet Mehta, Netomi's Founder and CEO, explained it. He said that once a brand's digital experience can reason, its teams have to manage it differently. They can't design every variation in advance, and they "also can't give frontier AI unlimited discretion over a global brand." Netomi's answer was Cortex, the Claude-powered interface in its ADX Studio product, where teams state business objectives in natural language and can simulate the results for different customers before anything goes live.